**Q: Our data team works entirely in its own tooling and would rather not run a script someone handed us. Is Anthropic's matching script mandatory for the EFS eligibility check?**

Running the script is optional. The eligibility check for Enterprise Frontier Safeguards (EFS) matches a customer against Anthropic's eligibility list, and you have two ways to do it. You can run the matching script from your Anthropic account team, or you can take the rules in the script's instructions and apply them with your own tools. Your data team can choose the second route as long as it follows those rules.

Either way, the match happens on your own systems. Nothing in the check sends Anthropic your customer list, and no individual customer's name is sent either.